Suppose an agent in a Claude Managed Agents cloud environment must run a command-line tool or reach an outside API that requires a key or token. The secret can be handed to a vault, so that the shell holds an opaque placeholder in its place and the true value is swapped in at egress, on the outbound request. This mechanism is the vault credential of type `environment_variable`, and it is the first thing to check before building a host-side custom tool for the call.